A student contributor wants two things on his laptop after Claude finished a feature in the cloud: the conversation, so he can keep asking questions, and the branch with the code. He isn't sure whether one step delivers both.

Teleporting in Claude Code pulls a cloud session into a terminal. When he teleports, Claude first verifies that he is in the correct repository, then loads the conversation. To get the session's branch as well, he checks the teleport requirements and runs:

```bash
claude --teleport
```

Those requirements are four. His changes must be committed, or stashed when Teleport prompts him. The checkout must be of the same repository, not a fork. The session's branch must have been pushed to the remote. And he must be authenticated to the claude.ai account that the cloud session used.